In a Claude API request, the computer use toolset is declared as one entry in the `tools` array, and that entry accepts four parameters. `type` is required and must be `computer_toolset_20260801`. The other three are optional: `configs` holds per-member settings, `cache_control` sets a prompt caching breakpoint at the toolset definition, and `allowed_callers` accepts only `["direct"]`. A minimal declaration uses `type` alone:

```json
{"type": "computer_toolset_20260801"}
```